`claude-fable-5-2-fast` is the model ID for fast mode with Claude Fable 5.2 on Claude in Microsoft Foundry, where the mode is offered for deployments hosted on Anthropic. Messages API requests for Claude Fable 5.2 can also use fast mode on the Claude API, on Claude Models on Google Cloud (Anthropic managed) and on Claude Models on Google Cloud (Google managed). Claude Mythos 5.2 has fast mode in Messages API requests as well, with its platforms listed separately.